Seasonal staff leave a ski resort operator each April, and weeks later their Claude seats are still taken because nobody removed the accounts. A developer wants the payroll system's termination event, which carries only an email address, to trigger the removal.

Two Admin API calls handle this for a Claude Enterprise organization. The first finds the member by email, here with the Python SDK:

```python
client = anthropic.Anthropic()

users = client.organization.users.list(email="departing@example.com")

for user in users:
    print(f"{user.id}: {user.email} ({user.role})")
```

The second is `DELETE /v1/organizations/users/{user_id}`, using the `id` just returned. The person's seat, if they had one, returns to the pool.

The Enterprise Admin API key needs `read:members` for the lookup and `write:members` for the removal. The email match tolerates variants of an address, so the code should confirm the person. Members holding administrative roles cannot be removed through the API.